Claude Platform on AWS shares its rate limits with the Claude API: the documented maximums on requests over a period of time apply there too. Billing works differently on this platform, and so does limit management. Fast mode is not available on Claude Platform on AWS, so an application that depends on it cannot use it there.